**`--color` forces color on, within limits**

`--color` turns on colored output in `ant`, the Claude API's command-line tool, and `--no-color` turns it off. With neither flag, standard output is colored only if it is going to a terminal. Both flags win over the `NO_COLOR` environment variable. `FORCE_COLOR` is the limit, since neither flag overrides it.

```bash
NO_COLOR=1 ant models list --format json --color
```

Provided `FORCE_COLOR` is not set, this command prints in color despite `NO_COLOR`.